Claude Code, Anthropic's agentic coding solution, came to act as an organizational knowledge repository at Brex, an "oracle" that answers questions about how the codebase functions. Brex's complex monorepo (a single repository holding many systems) uses Kotlin and Bazel, and understanding how its systems connect had always been challenging. Anthropic's October 2025 article called this role perhaps the most significant unexpected benefit. Content designer Andy Reed put it this way: "Now I've got the oracle sitting on my other monitor."